# Design note: a test environment for connector sign-up with Claude

**Context.** Our product will let new users sign up with their Claude account while they add our connector in Claude. Signing in with Claude is a Beta Service, meaning prerelease software covered by our agreement with Anthropic (such as the Commercial Terms of Service) and the Service Specific Terms. Anthropic can change endpoints, parameters and behavior during the beta, and the feature might not suit production use.

**Test server.** The feature requires a test server: a copy of our connector and its authorization server that our listing doesn't use.

**Test app.** We create a separate OAuth app in the Claude Console for the test server. It has the same client type as the main app and is set up the same way, with two differences. Its redirect URI is the test server's, and the test server receives this app's client ID. Publishing the test app isn't necessary.

**People.** Testing and review need a Console Admin who manages our listing on claude.ai with the same Claude account.

**What the tests exercise.** The flow has two nested requests. Claude's request reaches our authorization server and asks for access to the person's account with us. Within it, we send our sign-in request to `auth.claude.com` to ask who the person is, and the person approves that on Claude's approval page.

**Scope of the implementation.** Claude shows a **Continue with Claude** dialog box in more than one place. The authorization request doesn't vary by where the dialog box appeared, so we build and maintain a single handler.